**Q: How do I make Claude Code run my repo's install script whenever a cloud session starts or resumes?**

Add a SessionStart hook, which runs after Claude Code launches, to the repository's `.claude/settings.json`:

```json
{
  "hooks": {
    "SessionStart": [
      {
        "matcher": "startup|resume",
        "hooks": [
          {
            "type": "command",
            "command": "bash \"$CLAUDE_PROJECT_DIR\"/scripts/install_pkgs.sh"
          }
        ]
      }
    ]
  }
}
```

The `matcher` restricts the hook to the `startup` and `resume` events. `$CLAUDE_PROJECT_DIR` resolves to the repository root, so `scripts/install_pkgs.sh` is found from any working directory.

This approach covers cloud sessions outside a project's threads, because a project's cloud thread doesn't run hooks from a repository's `.claude/settings.json`. The hook also runs locally, so for a cloud-only install, have the script exit unless `CLAUDE_CODE_REMOTE` is `true`.